Moving a cache-heavy workload from Claude Sonnet 5 to a newer Sonnet halves the price of cached reads, from $0.20 to $0.10 per million tokens, while input ($2), 5-minute writes ($2.50), 1-hour writes ($4) and output ($10) stay put. Coming from Claude Sonnet 4.6, the starting point is $0.30 hits, $3 input, $3.75 and $6 writes, and $15 output. The models with the $0.10 prompt caching hit price are Claude Sonnet 5.5 and Claude Sonnet 5.6.